Bug reports keep reaching Kofi: his TypeScript Model Context Protocol (MCP) server offers tools with rich HTML views, and people on text-only clients get nothing usable. His stopgap is a hard-coded list of client names, which goes stale quickly.

SEP-2133, the MCP extensions proposal created 2025-01-21, says servers SHOULD check client capabilities before offering features specific to an extension, an optional addition to the protocol. Its TypeScript pattern inspects what the client declared:

```typescript
const hasUISupport = clientCapabilities?.extensions?.[
  "io.modelcontextprotocol/ui"
]?.mimeTypes?.includes("text/html;profile=mcp-app");

if (hasUISupport) {
  // Register tools with UI features
} else {
  // Register text-only fallback
}
```

The check passes only when the client lists the UI extension and includes that MIME type in its settings. Kofi registers UI tools in that case and text-only versions otherwise. SEP-2133 is a historical record; the current MCP specification is authoritative.